**"Do we need to open a port?" A conversation about custom tools in Claude Managed Agents**

**Ops engineer:** The agent has to query Linear, and we've chosen not to hand that key to a vault. How does it get access?

**Developer:** It never gets the key. For a non-MCP API or a CLI that needs an API key, a token or a service-account credential, we declare a custom tool, which is a tool that the agent requests and our code runs. In TypeScript, the agent's declaration has no credentials in it:

```ts
tools: [{ type: 'custom', name: 'linear_graphql', input_schema: { /* query, vars */ } }]
```

**Ops engineer:** Then what actually calls Linear?

**Developer:** Our orchestrator, the process that reads the session's server-sent events (SSE) stream. When an allowed `agent.custom_tool_use` event named `linear_graphql` arrives, it runs `linear.request(event.input.query, event.input.vars)` with the host's key. It then returns the output as a `user.custom_tool_result` event through `client.beta.sessions.events.send()`. The container never sees the key.

**Ops engineer:** That sounds like a webhook. Which inbound port do you want?

**Developer:** None, because the orchestrator is a client and not a server. The tool request comes down a stream that we already hold open with our Anthropic API key, and the result goes back through `events.send()` under that same key. No public endpoint exists, and nothing unauthenticated is listening.

**Ops engineer:** Will we repeat this design when the agent needs `gh`?

**Developer:** The shape carries over unchanged. It suits the `gh` CLI, local eval scripts, and anything else that depends on host-side auth or binaries.